**Q: I'm nervous about flipping on the extension allowlist. A colleague told me it uninstalls everything people already have in Claude Desktop. True?**

Your colleague is mistaken about the uninstalling. When an Owner or Primary Owner of a Team or Enterprise plan enables the desktop extension allowlist, the Claude desktop app turns off any installed desktop extensions that aren't on the allowlist. Those extensions stay installed on the user's machine. People aren't left guessing either, since they see a message listing the extensions that were turned off. Expect an interruption for anyone who relies on an unlisted extension, because it stops being active even though it hasn't been removed.